**Q: My nf-core/rnaseq run keeps dying at the STAR index step. A colleague says more memory may fix it. Is that a recognized remedy?**

It is one of two suggested remedies. The troubleshooting notes for nf-core/rnaseq 3.22.2 in the nextflow-development skill of Anthropic's Bio-Research plugin suggest increasing memory when the STAR index fails:

```bash
--max_memory '64.GB'
```

The alternative in those notes is to provide a pre-built index for the STAR aligner through `--star_index`, a parameter that is otherwise optional because the pipeline builds the index when none is supplied:

```bash
--star_index /path/to/star/
```